Does a real MCP server have to be listed in the Compose file before Claude can reach it through a tunnel? In the MCP tunnels quickstart on Claude Platform, currently a research preview, it does not. Running it on the same Docker network as the stack is the alternative to adding it to `docker-compose.yaml`. The other two steps apply in both cases: give the server a route, meaning a name and address under `routes` in `config/mcp-proxy.yaml`, and then restart the proxy with `docker compose restart mcp-proxy`.